**Semantic search isn't available for our organization in Claude Academy. So queries from an AI client calling the `search_academy` MCP tool stay away from Google Cloud too, correct?**

That assumption doesn't hold. On the Academy site, a signed-in member whose organization lacks semantic search (ranking pages by meaning) gets keyword matching, and the text isn't sent to Google Cloud. The MCP route behaves differently because Claude Academy's MCP server is unauthenticated.

Where the `search_academy` tool ranks results by meaning, the searches an AI client makes with it go to Google Cloud, one of Anthropic's service providers, regardless of which organization you belong to.